Last week a print shop network's prepress plugin failed its content scan. Today the same version, with no new upload, shows a mere warning in the developer's report, and he suspects a caching bug.

A likely cause is an allowance made in claude.ai. In a Claude Enterprise organization, owners can allow a plugin version whose scan failed, and so can members whose custom role can manage Libraries. The Plugins API can then report `content_scan` as `completed` with `warn`, carrying the failed scan's `reason`. No part of the response says that someone allowed the version. His report should therefore treat every `warn` from `GET /v1/organizations/plugins/{plugin_id}/versions/{version}` as ambiguous: it is either an ordinary warning or a failed scan that was allowed.